Luis runs a bike repair and rental shop and relies on an app that his daily sales call routine does not mention. He asks whether it can be brought in or whether he is limited to the named tools.

In Anthropic's Small Business plugin, the connectors named in the `call-list` skill are described as "the tested paths, not a wall." When an owner wants the flow to use a tool that isn't connected or listed, the skill offers `build-connector`. That skill checks the connector directory first and otherwise connects through Zapier, never hand-building against a raw API. Once the connection exists, Luis's app joins `call-list` like any other optional connector, under the same approval gates: no automatic emails, no unconfirmed calendar blocks and no automatic HubSpot deal stage updates.